A freelance developer has agreed to add payments to a client's shop, and the client collects money through Mercado Pago. She works in Claude Code and wants help that spans the whole job, from building the integration to checking it before handover.

The Claude marketplace lists a plugin named Mercado Pago for this purpose. It is a Mercado Pago integration toolkit for Claude Code, built around one agent that routes to four skills:

- `mp-integrate`, a wizard for Mercado Pago products such as Checkout Pro and Subscriptions
- `mp-webhooks`, a webhook receiver scaffold with diagnostics
- `mp-test-setup`, for test users, credentials and test cards
- `mp-review`, for quality and security checks

Each part of her project, from building through notifications and testing to review, has a matching skill behind that single agent.